**Q: Do I have to send a version header when I ask which workspaces a federation rule is enabled in? If I do send one, what does it look like?**

The header is optional. The Claude API's List Federation Rule Workspaces endpoint accepts `anthropic-version` as an optional string header, and Anthropic's example request sends the value `2026-10-21`:

```bash
curl https://api.anthropic.com/v1/organizations/federation_rules/$FEDERATION_RULE_ID/workspaces \
    -H 'anthropic-version: 2026-10-21' \
    -H "Authorization: Bearer $ANTHROPIC_API_KEY"
```

The credential is what you cannot leave out. The bearer value in that command must be an OAuth access token with the `org:admin` scope, because this endpoint does not accept Admin API keys.